The Clear Street Studio connector, which links Claude to a user's Clear Street accounts, is described in its Claude marketplace listing as read-only. The listing names three actions that it can't take: placing orders, moving cash and changing the user's accounts. Its role is to answer plain-language questions about the portfolio and account activity.